ClickHouse Agents is a feature built into ClickHouse Cloud, the fully managed analytical database, and it is powered by Claude. It lets users query and explore their ClickHouse data through conversation. A user does not have to write SQL for these queries and does not have to write orchestration logic either.